`CMA_STORE__CREDENTIALS_ENCRYPTION_KEY`, the environment-only form of `store.credentials_encryption_key`, holds the key that encrypts the credentials that a self-hosted Claude Managed Agents server stores in its PostgreSQL database. If your only copy is lost or overwritten, the credentials encrypted under it are lost too. Setting `store.allow_unencrypted_credentials` to `true` doesn't always remove the need for a key. One is still required when the database has ever had a key, when the server runs on Docker Compose, when `git.allowed_hostnames` is set, or when OAuth credentials are stored without a secret manager.